Anthropic's August 12, 2025 announcement of 1M token context for Claude Sonnet 4 also looked beyond the developer platforms where the feature was in public beta. The company wrote: "We're also exploring how to bring long context to other Claude products." Long context refers to the model's support for up to 1 million tokens of context.